**FileChanged hook event**

`FileChanged` is a Claude Code hook event that runs when a watched file changes on disk. Detection comes from a filesystem watcher and not from inspecting tool calls, so the hook runs no matter what made the change: an `Edit` or `Write` tool call, a script that Claude runs with `Bash`, or a process entirely outside Claude Code. A common use is reloading environment variables when project configuration files change.